`gsc-api-bulk-export-contract` is one of the skills in GSC (Search Console) Optimizer - Automations.app, a plugin listed in the Claude marketplace. It audits a Google Search Console bulk-export dataset that has already been authorized. According to the listing, the audit takes in the dataset's daily partitions, its table grain (what a single row represents), missing exports and cost-safe query planning. Large exports are among the uses stated for it.